**Q: If I send a picture to my Telegram bot, how does Claude Code get at it? I'd also like it to have the full-quality version.**

The Telegram plugin (`telegram@claude-plugins-official`) downloads inbound photos to `~/.claude/channels/telegram/inbox/`. It includes the local path in the `<channel>` notification, so the assistant can open the file with `Read`.

Quality is a separate matter, because Telegram compresses photos. If you need the original file, send it as a document instead of a photo: long-press it and choose Send as File.